**Q: We linked a bunch of customers with just `billing:attribution`, and now we want refresh tokens. If we add `offline_access`, I expect the existing Linked billing connection just gets upgraded in place, right?**

It doesn't. For a customer who is already linked, adding `offline_access` makes a new connection, and that new connection replaces the earlier one. A connection is the link between the customer's Claude organization and one of your user profiles. Have your back end store the connection ID and OAuth tokens returned by the new approval's code exchange. The scope to request is `billing:attribution offline_access`, and your app needs **Offline access** turned on. This behavior applies to Claude Platform's Linked billing beta.